A small vendor sells an engineering-metrics dashboard and is adding a connector that imports customers' Claude Code usage. The connector works, but its requests carry nothing that says which product sent them.

Integrations built on the Claude Code Analytics API should set a User-Agent header, which helps Anthropic understand usage patterns. The suggested form gives an app name, a version and a URL:

```text
User-Agent: YourApp/1.0.0 (https://example.com)
```

The vendor swaps in its own details and sends the header next to the version and Admin API key headers:

```bash
curl "https://api.anthropic.com/v1/organizations/usage_report/claude_code?starting_at=2025-09-08" \
  -H "anthropic-version: 2026-10-21" \
  -H "x-api-key: $ANTHROPIC_ADMIN_KEY" \
  -H "User-Agent: YourApp/1.0.0 (https://example.com)"
```

The header identifies the integration, while authentication still comes from the Admin API credentials.